**Q: I put my `ANTHROPIC_API_KEY` in `.env` for the Slack × Claude Managed Agents quickstart, so `ant apply` will pick it up from there, right?**

It won't, because `ant apply` does not read a `.env` file. The command, which provisions the quickstart's agent and environment, needs one of two things: a login through `ant auth login`, or an `ANTHROPIC_API_KEY` that has been exported in your shell. With the login route, the sequence looks like this:

```bash
ant auth login                  # or export ANTHROPIC_API_KEY
ant apply --yes agents environments
```

A key that sits only in `.env` satisfies neither requirement.